Before letting her analysts rely on it, a team lead at a logistics firm asks what happens between typing a chart request and receiving an image.

For `/create-viz`, the charting skill in Anthropic's Data Analyst plugin, the answer is a workflow of six steps that Claude is instructed to follow:

1. Understand the request by determining the data source, the chart type, the purpose and the audience.
2. Get the data.
3. Select a chart type.
4. Generate the visualization with Python code.
5. Apply design best practices.
6. Save and present the chart.

The first step is where her analysts' wording matters most. The purpose may be exploration, a presentation, a report or a dashboard component. The audience may be a technical team, executives or external stakeholders. Stating both in the request gives Claude what that step sets out to determine.